**Q: Is what I see scrolling by in my terminal the same thing Claude Code "remembers" during a session?**

Not quite. What Claude knows about your session is whatever sits in Claude Code's context window, and that is more than the terminal shows. The window holds your instructions, the files Claude reads, Claude's own responses, and content that never appears on screen. Claude Code also loads startup material such as the system prompt, CLAUDE.md, auto memory and skill descriptions into the window before you type your first prompt. The terminal is therefore not a complete picture of what Claude is working from or how full the window is.